`anthropic.types` in the Anthropic Python SDK exports specific error types, each paired with a type whose name ends in `ErrorDetails`. Examples include `EnforcedSpendLimitReachedError`, `ContractSpendLimitReachedError`, `RampLimitExceededError`, `InferenceGeoRequiredError`, `OrganizationOnHoldError`, `ClaudeCodeVersionTooOldError`, `CMEKKeyDisabledError`, `SkillNameTakenError`, `SandboxEgressRestrictedError`, `RequestBodyTooLargeAfterDecodingError` and `StorageNotReadyError`. The details type adds `Details` to the error's name, so `SkillNameTakenError` pairs with `SkillNameTakenErrorDetails`.

```python
from anthropic.types import SkillNameTakenError, SkillNameTakenErrorDetails
```